A function that allows or denies tool calls in the Python Agent SDK takes the tool's name as a string, the tool's input parameters as a dict, and a `ToolPermissionContext` object with further details. It returns an awaitable, so it can be written as `async def`, and its answer is either `PermissionResultAllow` or `PermissionResultDeny`. The union of those two types is named `PermissionResult`.

```python
async def can_use_tool(tool_name, input_data, context):
    if tool_name == "Read":
        return PermissionResultAllow()
    return PermissionResultDeny(message="Only Read is permitted")
```

The SDK's alias for this callback shape is `CanUseTool`.